**Earlier previews of mid-conversation tool changes are deprecated**

The earlier previews of mid-conversation tool changes, the Claude beta for adding and removing tools between turns, used a different beta header and different block shapes. Both are deprecated, so preview code needs updating in both places. The current form is `tool_addition` / `tool_removal` blocks with `inline-tools-2026-09-15` or `mid-conversation-tool-changes-2026-07-01`. A current addition in Python, for a tool already declared in `tools[]`:

```python
{"role": "system", "content": [
    {"type": "tool_addition", "tool": {"type": "tool_reference", "name": "get_forecast"}},
]}
```